Marco runs platform tooling at a retailer and wants one script to raise the usage credit cap for everyone on a given seat tier. He sent a limit with a scope type of `seat_tier` and received a 400 error reading "scope.type: not yet supported".

The Claude Enterprise Admin API, in public beta for Enterprise organizations with usage credits enabled, writes limits for individual members only. `POST /v1/organizations/spend_limits` accepts `scope.type: "user"` and rejects every other type with that message. Seat-tier, group and organization-level defaults are configured in claude.ai settings, so the tier-wide change belongs there.

His script remains the right tool for exceptions, with a key that has the `write:spend_limits` scope and a body naming one person:

```json
{"scope": {"type": "user", "user_id": "user_01AbCdEfGh"}, "amount": "75000"}
```